# Review notes: a PAC script proposed for Claude Desktop on 3P

A network team proposed these rules for its PAC (proxy auto-configuration) script.

| Rule | Answer |
| - | - |
| Inference gateway | `proxy-server`, then `DIRECT` |
| Ordinary websites | `proxy-server`, then `DIRECT` |
| Restricted hosts | `proxy-server` only |
| Branch-office clients, detected with `myIpAddress()` | A SOCKS proxy for all hosts |

**Blocking: `DIRECT` in the gateway rule.** The script gives one proxy plus `DIRECT` for both the inference endpoint and an ordinary website. If that proxy accepts no connection while the gateway accepts a direct one, a local Code session connects directly to every host, including the restricted hosts meant to go only through the proxy. Remove `DIRECT` from the gateway's answer to keep Code sessions behind the proxy.

**Blocking: SOCKS for branch offices.** The agent, the Claude Code engine that runs each session, is handed `http://` and `https://` proxies only. The app skips a SOCKS answer. Branch agents would then connect directly, or through whichever `http://` or `https://` proxy was last named for the inference endpoint since Claude Desktop started.

**Caution: the subnet test.** On macOS and Windows, the sandboxed shell, where task commands execute, evaluates the script itself. There `myIpAddress()` reports the sandbox's internal address instead of the device's, so the shell may match a different rule than the device does. Pinning the script from managed configuration does not change this.

**Note: the short name `proxy-server`.** It has no dot, so inside the sandbox it is looked up under the device's DNS search domains if the bare name does not resolve. Names containing a dot are looked up exactly as written.